**I've always thought of `terraform destroy` on a config-style resource as "Terraform forgets about it." Same for a Claude Tag Slack channel?**

Not for channels. Destroying `anthropic_beta_claude_tag_slack_channel` removes the channel from Claude Tag, and the channel's sessions and memory are removed with it. There is no way to undo this.

The behavior you describe belongs to the workspace resource, `anthropic_beta_claude_tag_slack_workspace`, where a destroy only stops managing the workspace. If you want Terraform to let go of a channel and leave it in Claude Tag, use a `removed` block, or run `terraform state rm` before deleting the resource block. The channel's `deletion_protection` argument is on by default, and a destroy plan fails while it's `true`. The Claude Tag API is in beta for Claude Enterprise organizations only.